**Q: When I register on ClinicalTrials.gov, do the "Endpoints" in the clinical-trial-protocol skill's FDA template match what the registry calls Outcome Measures?**

They do. Section 3, Objectives and Endpoints, of `FDA-Clinical-Protocol-Template.md` in Anthropic's anthropics/healthcare repository explains how its vocabulary maps to the registry for purposes of registration and reporting. The template's term Endpoints aligns with ClinicalTrials.gov's Outcome Measures, and its term Objectives aligns with ClinicalTrials.gov's Primary Purpose. In the template, an objective is the scientific question that the study is performed to answer, and an endpoint is a specific measurement or observation used to assess the effect of the study intervention.